Ben runs operations at a small design agency. He wants to automate one modest task and doubts that he needs gateways, runtimes and transcript storage first.

Anthropic's article "Don't let infrastructure slow down your agent build" (December 14, 2026) says the full infrastructure isn't always critical. It gives four examples where a team might not ask for everything up front:

- The team is still deciding whether the use case is worth it. A prototype on mock data comes first.
- The task is a single model call with no tools. A spreadsheet of inputs and expected outputs and a short script are enough, since there is no environment to isolate.
- The agent only reads static documents. Anthropic recommends one of its agentic products, like Claude Code.
- The team wants an early win and security and compliance risks are low. Scheduled tasks in Claude.ai or other simple workflows or agents can achieve a lot.